**The workflow-breakdown exercise in AI Fluency for Scientists**

The workflow-breakdown exercise in AI Fluency for Scientists (beta) on Claude Academy starts with the learner working alone: they pick a workflow they repeat and list its steps. They then go to their course chat and have Claude break down the same workflow, answer Claude's questions, and compare Claude's list with their own. Once the table is right, they send this request in the same chat:

```
Save the table in my folder as a file called "workflow steps."
```